An old tutorial on building a screenplay-feedback tool recommends Claude Opus 4.1, and a hobbyist following it wonders where that model runs today and what it costs.

Claude Opus 4.1 is retired, except on Claude Models on Google Cloud (Google managed) and Bedrock. Claude Opus 4 is retired too, with only Claude Models on Google Cloud (Google managed) as its exception.

Anthropic lists the same prices for both, per million tokens (MTok): $15 for base input, $18.75 for writes to the 5-minute prompt cache, $30 for writes to the 1-hour prompt cache, $1.50 for cache hits and refreshes (reads from the cache), and $75 for output. On those partner-operated platforms the cloud provider sends the invoice and publishes the official pricing.

For comparison, Claude Opus 5.6 lists $4 / MTok for input and $20 / MTok for output.